`@anthropic-ai/vertex-sdk` at v1 needs v1 of `@anthropic-ai/sdk`, and its earlier versions need an `@anthropic-ai/sdk` below 1. Four other Anthropic TypeScript packages follow the same pairing: `@anthropic-ai/bedrock-sdk`, `@anthropic-ai/foundry-sdk`, `@anthropic-ai/aws-sdk` and `@anthropic-ai/google-cloud-sdk`. When `@anthropic-ai/sdk` goes to 1.0.0 for Claude API version `2026-10-21`, whichever of the five are in use move to v1 in the same upgrade. One left behind causes the package manager to install a second, older copy of `@anthropic-ai/sdk` for it. Amazon Bedrock calls to models numbered 4.6 or lower keep their current SDK version.